A mobile developer named Grace presses Shift+Tab in Claude Code to cycle through permission modes and finds auto mode missing. She tries `--permission-mode auto` and the session still opens in Manual mode. The cause is her company's managed settings, the policy her platform team deploys, which contain this top-level key:

```json
{ "disableAutoMode": "disable" }
```

It takes auto mode out of the Shift+Tab cycle. Any session that would have begun in auto mode begins in Manual mode (`default`) instead, whether the `--permission-mode auto` flag, a settings file or the built-in default selected it. Plan mode is affected as well: when Grace approves a plan, Claude Code offers auto-accept edits in place of auto mode. Her own settings files can't override a managed value. An administrator who wants this behavior adds that line outside the `permissions` object.